**Nine organization roles in the Claude API**

Nine role values are defined for organizations in the Claude API. Two of them contain "owner": `"owner"` and `"primary_owner"`. Two contain "admin": `"admin"` and `"membership_admin"`. Two end in "user": `"user"` and `"claude_code_user"`. The remaining three are `"billing"`, `"developer"` and `"managed"`. Code that handles a role from the Claude API's Organization endpoints should account for all nine strings, which together make up the type named `OrganizationRole`.